# How Workforce Identity tokens work in Claude Desktop on 3P

Claude Desktop on 3P can use Claude models on Google Cloud's Agent Platform (formerly Vertex AI) for users who have no Google identity. The approach is called in-app Workforce Identity sign-in. Users authenticate with the organization's own identity provider (IdP), such as Microsoft Entra ID, Okta or Ping.

## The sign-in sequence

First, the app opens the system browser and runs an authorization-code flow with PKCE against the IdP. Second, it takes the ID token that the IdP returns and exchanges it at `sts.googleapis.com` for a Google Cloud access token. Third, it stores the IdP's refresh token, encrypted with the operating system's secure storage.

## Renewal

Silent renewal depends on that refresh token. To obtain one, the app includes the `offline_access` scope in its request. Some IdPs reject the scope on this client; one example is a PingFederate public client without the Refresh Token grant type enabled. An administrator handles that case by setting the `omitOfflineAccess` field of `inferenceVertexWorkforceOidc`, the key that describes the OIDC client registered in the IdP, to `true`. The app then has no refresh token, so users are prompted to sign in again whenever the IdP's ID token expires, typically about once an hour.

## The broker variant

Organizations whose IdP is Microsoft Entra ID have a second route on Windows and macOS. Setting `inferenceVertexWorkforceAuthFlow` to `broker` moves the sign-in from the system browser to the OS identity broker. In that mode the `issuer` in `inferenceVertexWorkforceOidc` must be `https://login.microsoftonline.com/TENANT_ID/v2.0`, and the sign-in needs no loopback redirect URI. The exchange at `sts.googleapis.com` happens exactly as in the browser flow.